On her last city break, a wedding photographer followed a homemade schedule that put a museum at ten and lunch across town at eleven, and one restaurant on her list had closed for good. Before the next trip she turns to Claude for the itinerary, and two requests belong in her prompt. First, she asks Claude to search the web for current recommendations. Second, she requests realistic timing built around actual distances and movement throughout the day. A sentence like this covers both: "Research current recommendations and build a realistic 5-day itinerary with actual walking times, meal schedules, and weather considerations." Web search needs to be enabled for the research. In the new Claude experience there is no toggle for it, and Claude searches the web when that helps.